**After the container is gone, does the worker still hold a valid token for that session? How do I end it from Python on self-hosted Claude Managed Agents?**

Force-stopping the session's work item is what ends the worker's token for the session. The work item is the session's entry in the environment's queue, and an administrator stops it once the sandbox is down. In the Python SDK, the call is in the `beta` namespace and takes the session ID and the environment ID:

```python
client = Anthropic()

work = client.beta.environments.work.stop(
    "sesn_local_011CZkZAtmR3yMPDzynEDxu7",
    environment_id="env_local_01595EKxaaTTGwwY3kyXdtbs",
    force=True,
)
print(work.state)
```

Confirm that the printed state is `stopped`. For a session that has been deleted, the call fails with a `404` error.